**Q: I added `OTEL_LOG_MANAGED_SETTINGS=1` to our repo's project settings so I could see which managed settings each Claude Code session picks up. Nothing changed. Why?**

A value in project or local settings doesn't turn this option on, so it has to be set somewhere else. Check the version too, because the variable requires Claude Code v2.1.274 or later. It is disabled by default.

Once `OTEL_LOG_MANAGED_SETTINGS=1` takes effect, Claude Code adds two things to its managed settings resolved telemetry events: the managed settings in redacted form, and a SHA-256 digest. The digest is computed from the settings before redaction, so it describes the original settings and not the redacted copy in the event.